**Suppose I drop a tool from my agent mid-session while a call to it is still pending my confirmation. Does the call hang forever?**

It doesn't. On the primary thread of a Claude Managed Agents session with async tools (beta), updating the agent's tools to remove the tool of a call that waits on you causes the server to close that call. The script that made the call receives the error and keeps going, so you may see the session turn `running` without having sent any event.

The close isn't always immediate. It can be held until the thread next runs, for example after your next `user.message`. Sending a confirmation in that gap won't allow the call.